The PeakVI reference in the scvi-tools skill of Anthropic's Bio-Research plugin states that peak selection for ATAC data is less established than feature selection for RNA-seq, and it offers three options. Option A keeps the top 50,000 most accessible peaks. Option B keeps high-variance peaks, described as the most informative for clustering. Option C keeps peaks within promoter regions or gene bodies and requires peak annotation. Option B uses scikit-learn:

```python
from sklearn.feature_selection import VarianceThreshold

selector = VarianceThreshold(threshold=0.05)
selector.fit(adata.X)
adata = adata[:, selector.get_support()].copy()
```